**In what order do I run the thinking probe so the paid steps come last?**

`drop_block_probe.py` tests captured Claude API conversations for invalidated thinking blocks on models with preserved thinking, such as Claude Fable 5.1. From free to billed:

```text
python3 shared/preserved-thinking-migration/drop_block_probe.py captures/ --dry-run
python3 shared/preserved-thinking-migration/drop_block_probe.py captures/ --yes --count-tokens --mode error
python3 shared/preserved-thinking-migration/drop_block_probe.py captures/ --yes --json probe.json
python3 shared/preserved-thinking-migration/drop_block_probe.py captures/ --yes --mode error
```

The first line validates the capture, prints the plan and sends nothing. The second is a free pass on the token-counting endpoint, where 400 responses mark the breaks. Billing starts with the third, a `drop_block` replay that removes mismatched blocks instead of failing, with one conversation per file. The fourth is also billed: it sets `prefix_mismatch_behavior` to "error", and you run it if you want the 400 text.